**Writing an accurate log message for a failed lookup**

Logging "session expired" on every 404 would be a guess. For a Claude Enterprise session on a user's machine, the Compliance API gives the same 404 when every call has aged past retention, when zero data retention is in effect, when the session does not exist, and when it sits outside the organizations the key can read, including under a different parent organization. A malformed ID is distinguishable, as it yields 400. These responses come from `GET /v1/compliance/apps/sessions/local/{session_id}`, whose successful reply is the bare session object without envelope or transcript.